**When Claude stops a response because of an image**

Someone on an individual or Team plan who is using Claude Opus 5.6 or Claude Sonnet 5.6 may see a response stop, with Claude telling them about it. This happens when an image in that response has been flagged. The flag may be mistaken, since the screening is capable of error. The feature behind the stopped response is Claude's automated image checks, which cover those two models on those plans.